**My token looks perfectly fine when I read it, so why does Claude Code keep telling me the header value is invalid? I copied it straight out of the chat message my teammate sent.**

The copy is the likely culprit. Claude Code's invalid request header value error usually comes from a credential pasted from a document or a chat, where an invisible character or a stray line break came along with it. A zero-width space, for example, doesn't show when you read the token, but an HTTP header can't carry it, so Claude Code stops the request before sending. Set the variable named in the message again, and retype the characters around the reported position by hand instead of pasting from that same chat message.